Working with Conquest strategies inside Claude involves tools for both retrieving and changing things. The names `get_strategy_suggestions` and `get_strategy_annotations` refer to a strategy's suggestions and annotations, while `apply_strategy`, `set_strategy_enabled` and `update_strategy_settings` refer to applying a strategy, setting whether it is enabled and updating its settings. The plugin that supplies these strategy tools is the Conquest MCP Server in the Claude marketplace.